**Standards behind the workload authorization grant**

The workload authorization grant that a self-hosted Claude Managed Agents deployment sends to an OAuth authorization server rests on two specifications. It is a JSON Web Token (JWT) submitted under the JWT bearer grant type defined in RFC 7523, accompanied by the `resource` and `scope` parameters. Its `typ` header comes from the Workload Authorization Grant draft specification, and the value is `oauth-wag+jwt`.